Timing a change against the Claude API costs real money, so silence from the user is never treated as consent to run it. The code can be read and profiled on stated assumptions, but a paid measurement waits for approval, either a yes or a budget the user named that covers it. The price put to the user is worked out from their answers about restrictions, such as cost and quality limits. `/claude-api latency-optimize` sums this up in its default for any spend: "nothing billed".